**Bottom-up adoption of Claude Code at Money Forward**

Claude Code spread at Money Forward from the bottom up instead of the top down, according to Anthropic's case study. The company's trial of the tool was visible across the organization through a public channel, so any employee could follow along. When trial members shared their results, more than 200 engineers from teams outside the trial requested access, having seen their peers get real productivity gains.